Every Monday, a marketing coordinator at a regional law firm gathers search performance figures for the firm's website from both Google and Bing. He wonders whether he could get both sets of reports in Claude rather than collecting them separately.

The Claude marketplace lists a plugin for this, SEO by Markifact. According to its listing, the plugin relies on Markifact's SEO MCP, the component that does its search-optimization work, and that MCP "pulls Google Search Console and Bing Webmaster reports." These are the two report sources that the listing names, one for each search engine, so both halves of his weekly task are covered. The listing presents the reports alongside the plugin's stated purpose, which is tracking rankings, traffic and indexing in Claude.